**Why the Small Business plugin does not merge two CRMs**

Duplicate contacts, pipeline counted twice and a call list that names one person two times are what come out when two CRMs are merged. To avoid these results, Anthropic's Small Business plugin has its skills read a single CRM per business instead of a blend of two, just as it does for the ledger. The rule is called "one CRM of record" and is written in `small-business/shared/crm-of-record.md` in the anthropics/knowledge-work-plugins repository on GitHub.